**My SDK has no `async_tools` parameter**

*Trying to enable async tools for Claude Managed Agents, but I can't find the field in my installed SDK. Am I looking in the wrong place? We also use `EnvironmentWorker`, if that matters.*

Your version is probably too old. Async tools, which let the agent keep working while tool calls run, need the latest version of the SDK or the `ant` CLI, because older versions don't have the `async_tools` field. Upgrade whichever one you use to create sessions. `EnvironmentWorker` does matter: if it serves the tool calls, update it before you use async tools. The same applies when the session tool runner is the component serving the calls.